Cloud platforms are covered by the same data retention rule for Claude Opus 5.6 as the Claude API: 30 days, unless the organization is eligible for zero data retention (ZDR). Retention might need to be turned on at the platform. On Amazon Bedrock, retention that the account already turned on for another model can also apply to Claude Opus 5.6. Bedrock users should read about data retention there before switching, including who can use the model in AWS GovCloud (US).